Diagrams that double as videos, designs that serve as their own editors, talking slide decks, and docs containing interactive simulations have something in common: none fits an existing category. They are the Claude Design creations that Nate Parrott, a product designer at Anthropic, named as his favorites in July 2026. He urges designers to consider how their work can be alive, whichever tool they use. The idea comes from the line "Everything we draw should be alive by default," taken from the blurb of Bret Victor's talk "Stop Drawing Dead Fish."